A consulting firm's script clears out Claude projects when an engagement ends. Some deletes return a 403 `permission_error` although the key has the delete permission, and the script's string matching catches project failures but misses file failures.

In Claude's Compliance API, an organization's compliance settings can block a delete, rather than the key's scopes (permissions). This happens on two calls, for a project in the new projects experience or one of its files:

```text
DELETE /v1/compliance/apps/projects/{project_id}
DELETE /v1/compliance/apps/chats/files/{claude_file_id}
```

The two calls word their messages differently, so the script should branch on `error.details.error_code`. For `organization_requires_own_api_key`, it resends with a Compliance Access Key that covers only the project's organization. For `organization_compliance_restricted`, it does not retry.